**Q: I can't find custom-connector in any of the Claude for Manufacturing skill chains. It's a standalone utility, right? And how is it measured?**

Right. The plugin has five named chains, and custom-connector is not part of any of them. Like the `onboarding` skill, it sits outside them by design. Anthropic's skill file describes it as a utility that widens what every other skill can reach. The skill names two metrics for itself: systems reachable per customer, and time to first data from an unsupported system.